**Moving back and forward through pages of API keys**

To step back one page while browsing an organization's Claude API keys, take the ID at the start of the current page, returned as `first_id`, and send it as `before_id`. Moving forward mirrors this: the ID at the end of the page, `last_id`, is sent as `after_id`. The pattern applies to List API Keys (`GET /v1/organizations/api_keys`, beta). In this example `$FIRST_ID` contains the current page's `first_id`:

```bash
curl "https://api.anthropic.com/v1/organizations/api_keys?before_id=$FIRST_ID" \
    -H 'anthropic-version: 2026-10-21' \
    -H "Authorization: Bearer $ANTHROPIC_API_KEY"
```